A wedding-catering planner's agent keeps revising its note on menu pricing. To see what changed, the developer has been saving a copy of the note to a local folder every night.

Claude Managed Agents memory stores (beta) already record this: every change to a memory produces an immutable version. Listing versions returns the store's history with the newest entry first, and `memory_id` limits it to one memory. In Python, `store` is the store and `mem` is the pricing note:

```python
versions = client.beta.memory_stores.memory_versions.list(
    store.id,
    memory_id=mem.id,
)
for version in versions:
    print(f"{version.id}: {version.operation}")

version_id = versions.data[1].id
```

Since results run newest to oldest, index `1` holds the second most recent version. Omitting `memory_id` lists the whole store. Past versions might be deleted after 30 days, so export them through the API when longer history is needed.